A travel agency's booking assistant began as a weekend prototype in TypeScript on Claude Managed Agents, with a short `for await` loop that answered tool calls as they streamed in. Paying customers now use it. Refunds need a staff member's sign-off, and one supplier lookup sometimes runs for six minutes.

The team should rebuild on the Managed Agents TypeScript reference custom tool loop. A custom tool is one that the developer's own code runs, and the reference loop is Anthropic's fuller example client for answering such calls. It is the recommended starting point for a client that real users depend on when a call can need approval or can take over 325 seconds. This assistant meets both conditions. The simple streaming example doesn't handle dropped streams or restarts, and it stops on a tool error or failed send. The reference loop handles these cases and needs `@anthropic-ai/sdk` 1.19.0 or later.